"What should a rejection look like?" asks a developer at an escape room booking network. She has drafted a two-page proposal for a special failure payload with numeric reason codes, meant only for AI agents that try to sign in.

The proposal can be dropped. Her endpoint receives workload authorization grants, the short-lived JWTs that Anthropic sends so that agents in Claude Managed Agents can obtain an access token for an MCP server. The feature is in beta and available by request. When any check on a grant fails, such as an unknown issuer, a bad signature, an expired time window, or a `jti` that was already accepted, the authorization server returns a standard OAuth error. `invalid_grant` and `invalid_scope` are examples of such errors. An access token is issued only when every check passes.